**Overheard: an attorney and an engineer discuss a flawed summary**

*Attorney:* This summary from Claude skipped the termination clause in the supply agreement. I have already fixed it. Can I discard the first version and move on?

*Engineer:* Log the case first. We intend to fine-tune Claude, meaning retrain it on our own examples, which is currently possible only through Amazon Bedrock. Preparation begins with gathering instances where the summaries were inadequate, and a missing critical legal detail is one of those.

*Attorney:* What else belongs on the list?

*Engineer:* Summaries in which Claude misunderstood the context, and summaries that use inappropriate legal terminology. If a term of art is wrong for the document, flag it.

*Attorney:* So you want a list of mistakes.

*Engineer:* The list is only the beginning. The dataset needs each original legal document with your corrected summary next to it. For today's case, that is the supply agreement and the version you wrote with the termination clause restored. Those pairs are how Claude learns the behavior we want.

*Attorney:* When can I stop sending them?

*Engineer:* There is no single cutoff, because fine-tuning is not a one-time process. Once the tuned model is producing summaries, some will still underperform, and we add those as new examples. Repeating that cycle is what gradually turns it into a model highly specialized for our legal summarization work.

*Attorney:* Then I will keep a folder open for the next batch.